**Q: A teammate told me that with the Data Analyst plugin from Anthropic's knowledge-work-plugins repo, Claude is supposed to give both mean and median for business numbers. True?**

Your teammate is right. The plugin's statistical-analysis skill instructs Claude, in bold: "Always report mean and median together for business metrics." The reason it gives is that when the two diverge significantly, the data is skewed and the mean alone is misleading.

The skill's sample narrative about session length shows such a gap: "The median session duration is 4.2 minutes, but the top 10% of users spend over 22 minutes per session, pulling the mean up to 7.8 minutes." A reader given only the 7.8 figure would overestimate the typical session.